# How to request a refund for a paid Claude plan in the support messenger

Payments for paid Claude plans are non-refundable by default. The exceptions are payments that Anthropic's Consumer Terms of Service expressly make refundable and cases where the law requires a refund. For a payment that qualifies, the request goes through the support messenger, a chat panel that opens on the right side of the window once you are logged in.

1. Log in to your Claude account.
2. Click your initials or name in the lower left corner.
3. Select "Get help" from the menu to open the messenger.
4. Click the "Send us a message" button.
5. Click "Accept," and then choose "Claude Refund Request" from the options.
6. Pick the reason for your refund.
7. Follow the prompts, which check whether you are eligible.
8. If you are eligible, stay in the messenger to cancel the plan and have it refunded.

**Customers in the EEA and the UK.** In the European Economic Area and the United Kingdom, you may receive a refund within 14 days of purchase, and you may find the option in your Settings. The amount is prorated according to your use.

**Monthly API credits.** If you have claimed monthly API credits on a Max, Ultra, or Team plan, refunding the plan stops new credits from arriving. The credits you already hold remain usable until they expire, but they can't be refunded.